Before giving Claude Code a client certificate for an OpenTelemetry collector that requires mutual TLS (mTLS), find out which OTLP protocol each signal travels over, because the certificate variables for `grpc` differ from those for `http/protobuf` and `http/json`. The rule is identical whether the signal is metrics, logs, or traces, which are in beta. A session sending to the Enterprise Admin Console's collector takes the HTTP variables regardless of protocol. In other sessions, the deciding value comes from a per-signal override like `OTEL_EXPORTER_OTLP_LOGS_PROTOCOL` or from the general `OTEL_EXPORTER_OTLP_PROTOCOL`.